**Q: Our Claude apps gateway policy allows only a custom model ID that we defined in the `models` block. I already set `enforceAvailableModels: true`, which I thought was enough, yet Claude Code sessions still open on the built-in default. What's missing?**

When `availableModels` has no alias and no built-in ID, sessions can keep starting on the built-in default despite that setting. Set `model` to one of the listed IDs in the policy's `cli` block as well:

```yaml
managed:
  policies:
    - match: { groups: [restricted-projects] }
      cli:
        availableModels: [restricted-claude-opus-4-8]
        enforceAvailableModels: true
        model: restricted-claude-opus-4-8
        env:
          ANTHROPIC_DEFAULT_OPUS_MODEL: restricted-claude-opus-4-8
```

The `model` key starts sessions on your custom ID. The `ANTHROPIC_DEFAULT_OPUS_MODEL` variable makes the `opus` alias and the Default option in `/model` resolve to that ID too.